A retired teacher has connected her account, opened a chat and stalled at the empty box. She has an idea for writing about local birdlife but doesn't know how to phrase the first request.

The listing for the WordPress plugin in the Claude marketplace, which builds and manages WordPress sites through a conversation, suggests three ways to start:

- "Help me create a website for my business."
- "Turn my idea into a blog or portfolio website."
- "Help me improve my existing WordPress site."

The second fits her case, since she has an idea and wants a blog. Her neighbour with a plumbing firm and no site would use the first, and someone whose WordPress site is already running would use the third. Each is a plain sentence that can be typed as written.